**Where Anthropic acts as an independent processor for Microsoft**

Sending conversation content solely to a configured endpoint, with storage on the local device, does not always mean that Anthropic never handles it. For one provider of Claude Desktop on 3P (third-party mode), Anthropic runs the Claude models, handles conversation data as an independent processor for Microsoft, and applies its data use terms. This holds whether the deployment is Hosted on Azure or Hosted on Anthropic. That provider is Microsoft Foundry.